`close <slug>` is the archiving subcommand of the matter-workspace skill in Anthropic's ai-governance-legal plugin (claude-for-legal repository). It moves the matter's folder from `matters/<slug>/` to `matters/_archived/<slug>/` and logs the close date in `history.md`, the matter's dated log. It never deletes anything. The skill states that archiving is not deletion and that closed matters remain readable for retention and conflicts purposes.